price-change-check is a skill within the Sale & Profit Check for Etsy plugin in the Claude marketplace. It checks what raising or lowering an Etsy price does to profit per sale, and how many fewer sales would still earn the same. Its intended use is when a seller asks whether to raise prices or what a price increase brings.